**Q: I'm designing a base type for compliance events. Which fields are shared across the activity objects, and which can I count on being there?**

Activity objects from the Claude Compliance API's `GET /v1/compliance/activities`, such as `IntegrationUserDisconnected`, `UserLoggedOut` and `MagicLinkLoginSucceeded`, share this core:

- `type`: the activity type, such as `user_logged_out`. It is optional, and each object defaults it to its own type name.
- `actor`: required, and one of several kinds, including `APIActor`, `UserActor` and `UnauthenticatedUserActor`.
- `id` and `created_at`: optional strings.
- `organization_id` and `organization_uuid`: optional strings that can also be null.

Of these, only `actor` is required. Individual types then add their own fields, for example `integration_type` on `IntegrationUserDisconnected` or `mfa_method` on `MagicLinkLoginSucceeded`.